The final quiz in AI Fluency for educators, a course on Claude Academy, has a pass mark of 80%. Any score of 80% or higher passes, and anything lower does not. Meeting that threshold on the 6 questions is what causes the completion badge to be added to the learner's account.